An executive assistant has been asked to arrange golf lessons for her manager. Before adding anything to Claude, she wants to see exactly which actions a golf coaching app exposes, and whether it only looks things up or can also make a reservation.

The Claude marketplace listing for PGA – Play Golf, an app for finding a PGA of America Golf Professional, names four tools, which are the actions that the app provides:

- `book_golf_lesson`
- `get_golf_coach_availability`
- `search_golf_coaches`
- `search_golf_programs`

Two of the four are searches, one for coaches and one for programs. A third, `get_golf_coach_availability`, corresponds to viewing when coaches are available. The fourth, `book_golf_lesson`, settles her question: PGA – Play Golf goes beyond lookup and includes booking a lesson that fits a schedule.